**`"updates"` works only together with its beta**

`"updates"` is a thinking `display` value in the Claude API that depends on the `thinking-display-updates-2026-08-18` beta. With both in place on a supported model such as Claude Mythos 5.2 or Claude Opus 5.6, each `thinking` block that contains text is a progress update, meaning a note Claude wrote between tool calls. When the beta is left off, the API treats `"updates"` like a value it does not know and returns a 400 `invalid_request_error`.